**Which addresses can the MCP tunnel proxy connect to out of the box, and what happens if I customize that?**

By default, `mcp-proxy` in the Claude Enterprise MCP tunnel stack can connect to three private IPv4 ranges: `10.0.0.0/8`, `172.16.0.0/12`, and `192.168.0.0/16`. The field that controls this is `upstream.allowed_ips`, a list of IPv4 addresses or ranges.

Once you set the field, your list takes the place of the whole default list, and none of the three ranges carries over. If some of your MCP servers sit in `10.0.0.0/8`, for example, that range has to appear in your list next to whatever you add. Go through your other servers and include each private range they use.